When Claude Code keeps failing with `Extra inputs are not permitted`, meaning an endpoint refuses a field such as `context_management` or `defer_loading`, the primary remedies are to update Claude Code or to make a gateway forward the `anthropic-beta` header. A fallback exists for cases those don't resolve: turning off pre-release capabilities through an environment variable. Set `CLAUDE_CODE_DISABLE_EXPERIMENTAL_BETAS=1` in the environment first, and only then start Claude Code.